Leads, contacts, opportunities and activities stored in Close CRM are examples of records that Claude can read once Close is connected to it. What Claude is able to see follows the permissions that the user has in Close, as the listing in the Claude marketplace states. The read access comes from the Close MCP server, named for the Model Context Protocol that it uses.